**Some of my practice questions have `[UNCERTAIN]` or `[VERIFY]` tags on them. What do those mean, and can I ignore them?**

They mark rules that Claude is not sure are right, and you should not ignore them. The `/law-student:bar-prep-questions` skill in Anthropic's claude-for-legal repository tells Claude never to state a rule it lacks confidence in without flagging it with `[UNCERTAIN]` or `[VERIFY]`. When you see either tag, check the cited rule against your bar prep course before relying on the question. The skill gives its reasoning directly: "A wrong rule I state confidently is a worse study session than one I skip."